**Should a remote browser accept downloads?**

Only when the host it runs on has the confined download setup; otherwise configure it to refuse them. This applies to any browser that keeps a filesystem apart from the process running the Claude SDK, such as one in another container. Two related questions also come up whenever files move in the beta browser toolset for Python and TypeScript: do an upload's paths and document IDs pass inspection, and does Claude get to see where a download landed? Both are answered by the `BetaFilePolicy`.